The `revoked_connection_ids` field in a revocation response is empty when the revoked access token came from a sign-in with Claude that didn't include `offline_access`. In this Beta Service, a sign-in connection between a person and an app exists only if the sign-in included that scope. With no connection to end, the revocation affects a single thing, the access token that was sent, and the response has no connection IDs to report.